# Worked example: from an audit prompt to a saved Claude Code workflow

A developer wants every route handler checked for the same flaw and asks Claude Code for a dynamic workflow, a JavaScript script that Claude writes to orchestrate subagents. (On a Pro plan, the feature is first turned on from the Dynamic workflows row in `/config`.)

```text
use a workflow to audit every route handler under src/routes/ for missing authentication checks, and adversarially verify each finding before reporting it
```

This pattern assigns one agent per file, then collects and verifies what they find. A saved workflow file in `.claude/workflows/` contains a `meta` block and then a body of plain JavaScript with top-level `await`. A small audit script, showing only the discovery and fan-out steps, looks like this:

```javascript
export const meta = {
  name: 'audit-routes',
  description: 'Audit every route handler for missing auth checks',
}

const found = await agent('List every .ts file under src/routes/.', {
  schema: { type: 'object', required: ['files'], properties: { files: { type: 'array', items: { type: 'string' } } } },
})

const audits = await pipeline(found.files, file =>
  agent(`Audit ${file} for missing authentication checks.`, { label: file }),
)

return audits.filter(Boolean)
```

**Step 1.** `agent()` spawns one subagent. The `schema` option makes it return JSON of that shape instead of prose, so `found.files` is an array. Claude Code inspects the schema first. If it can prove a contradiction, such as a `required` key that `additionalProperties: false` rules out, the call fails with an error naming the contradiction and the subagent never starts.

**Step 2.** `pipeline()` runs one subagent per list item. A third function, `parallel()`, is unused here: it runs a set of agent tasks at the same time and waits for all of them.

**Step 3.** `.filter(Boolean)` removes `null` entries. An `agent()` call resolves to `null` when you stop it mid-run or it hits an unrecoverable API error. `pipeline()` keeps each `null`, including the slot of an agent that stalled on every attempt.